**analytics-search (OG Ads Manager)**

`analytics-search` is the component of the OG Ads Manager plugin, listed in the Claude marketplace, that covers Google Analytics 4 and Google Search Console with Opus Growth. According to the listing, its scope includes traffic and key events broken down by channel, source and landing page. It also includes organic queries and pages, index status and sitemaps.